**After I move my data with "Bring what you can" in a Claude Enterprise domain claim, can I log back into the old account later to grab what got left behind?**

Don't plan on it. Once the move is done, your personal Claude account closes and will be deleted, together with anything that didn't move, according to Anthropic's data retention practices. That can't be undone, so save the leftover items before you confirm. Everything that did move stays in your organization's Enterprise workspace.

The timing differs for one group. If you subscribed through the Apple App Store, the personal account closes a few weeks after you move and is then deleted under the same retention practices.